**The four-step reconciliation check**

The reconciliation check for Usage and Cost Analytics API project and project tag reports (beta, header `analytics-usage-cost-2026-08-24`) applies when rows miss the total by more than rounding. Follow this order:

1. Confirm that rows with no project or no tag value are in your sum.
2. Compare `data_refreshed_at` on the report and the total. Different timestamps mean a refresh happened between requests, so send both again.
3. If they match, confirm that you read every page.
4. If you did, resend both requests, since results can change between pages.